**Q: Full menu of follow-ups after a portfolio-rebalance-review run?**

A: In Anthropic's Claude for Financial Advisors plugin, the portfolio-rebalance-review skill can offer these at its close, each only when the run can deliver it:

- Three further reads on the portfolio built in Step 2b, the analytics step: thematic and factor exposure, concentration and flagged issues, and a wealth projection.
- An alternative approach, drafted beside the plan already written: contributions only, or a rebalance to the band edge rather than to target.
- A comparison of current against proposed in Advisor Center, which saves the proposed book as its own portfolio.

When the advisor's request was meeting-shaped, meaning they were getting ready for a client meeting, the /pre-meeting skill is offered among these too.